A project-management startup wants an agent to move cards between columns on a kanban board. Most moves are a straight pull from one spot to another, but one widget needs the button kept down while the pointer pauses partway.

Claude Platform's browser use tool (`browser_toolset_20260801`) covers both cases. For the straight pull, `left_click_drag` takes `from` and `target`: it presses at `from`, drags to `target`, and releases, all in one call.

The fussier widget calls for a custom drag. `left_mouse_down` presses and holds the left button at a coordinate, and it pairs with `left_mouse_up`, which releases the button at a coordinate. Each takes its position in `target`.

Every one of these positions is a `CoordinateTarget`, so dragging uses coordinates and not element references. All three members accept an optional `tab_id`, defaulting to the active tab, and the startup's own browser automation performs the movements.